`session.status_idle` makes a slow trigger for handling subagent calls in a Claude Managed Agents (beta) multiagent session. It reflects the whole session, which goes `idle` only when none of its threads is `running`, so it can arrive long after one subagent made its call. Waiting for it isn't required. As soon as the cross-posted `agent.custom_tool_use` event reaches the primary thread (the session-level stream), the client can act on that call's outcome.